Marisol runs a small catering business and spent an evening with Claude working out a menu and prep schedule for a wedding. Her business partner needs to read the reasoning, so Marisol starts pasting replies into an email one block at a time. Halfway through, she wonders whether her partner, or anyone else, can already see the conversation somewhere.

Nobody can see it yet, because chats with Claude are always private by default. To let her partner read it, Marisol can use Claude's chat sharing, which creates a snapshot of the conversation and gives her a direct link to send. She clicks "Share" in the upper right corner of the chat and then "Copy link." The snapshot holds the messages sent before she shared. Users on Team and Enterprise plans can't share chats publicly.